A development manager wants to trial an AI coding helper with part of her team and asks how large a first group another enterprise used. At L'Oréal, early testing of Claude Code involved 30 to 50 developers. The Claude Platform case study on L'Oréal reported that this testing was showing promising results for engineering productivity. She should quote that as written, since it describes an early test and comes with no measured productivity figure. The trial belongs to one of the two primary ways L'Oréal uses Claude, namely across its software development lifecycle through tools like GitHub Copilot and Claude Code. The other is within AI assistants that require high-quality reasoning capabilities.